Halfway through a session, a data-pipeline debugging agent lowers how much its consulting model may write, to save money. The very next request comes back with a 400 error, although the messages were left untouched.

The agent uses the advisor tool on the Claude Messages API (beta header `advisor-tool-2026-03-01`), which lets an executor model consult an advisor model, and its history contains thinking blocks. Changing the advisor definition's `max_tokens` counts as an edit to `tools`. The same is true of changing `model`, `max_uses` or `caching`, or of removing the advisor tool altogether.

Any edit to `tools` invalidates the thinking blocks already in the conversation. If the executor model runs the prefix check, the request can be rejected with a 400 error. Setting `thinking.block_binding.prefix_mismatch_behavior` to `"drop_block"` (beta header `thinking-binding-controls-2026-08-01`) on that request and all later ones lets the conversation continue.